Getting from a score to the evidence behind it takes a single link when reviewing the round-by-round improvement of a Claude app against an eval, known as a hillclimb. Provided a trace file exists for a given cell, that cell points to it. This is how an extra hillclimb results page, static HTML produced in addition to `report.html`, meets its rule that every number leads to its evidence.